Pressmaster launched with a static questionnaire that turned a user's answers into copy. Anthropic's case study calls that first version functional but flat, since generic prompts produced generic output. CEO and co-founder Raoul Plickat recalled, "More and more users were asking for tools to help them create first-person content." The company then pivoted to a more dynamic system, one that builds a personalized model of how each user thinks about their domain.